**One view instead of five browser tabs**

Every Monday, a sales director copies numbers from a database export and several online services into a slide. The figures are stale by the time colleagues see them, and he would prefer a single current view that he can pass around.

Major, a Claude-powered app-building platform on the Claude Marketplace, lists this among its uses under "See your business in one place." According to the listing, a user describes a dashboard and Major builds it. The dashboard pulls live data from the company's databases and SaaS tools (software delivered as an online service) into one shareable view.

In the director's case, the step is to describe the dashboard he wants. Because the data is live and the view is shareable, it would address both the staleness and the weekly copying.